A morning overview for an agent, property ad texts in three languages, and house rules for handling CRM records are the three jobs covered by skills in one real estate plugin in the Claude marketplace. They are handled by `daily-briefing`, `listing-texts` and `omnicasa-basics`, in that order. All three skills come with the Omnicasa plugin, which works with a user's Omnicasa data.